Suppose an agent on a self-hosted Claude Managed Agents server runs commands that call `api.github.com` with a secret, and you want that secret kept out of the sandbox. Give the sandbox a placeholder and let the egress gateway proxy supply the true value in outgoing requests to the hosts that the credential names. The feature that works this way is the environment variable credential.